Anyone weighing many latency changes to a Claude workload on an eval faces five questions. Which wait matters, and at which percentile? What result clears the quality bar? How much may a task cost? When do two timings count as different? Which option wins a tie? A measured latency search answers all five in writing before the first comparison, using numbers from a baseline run of the current setup. The written answers are known as the search's five decision rules.